**Can someone just give me the wording? What do I type into Claude Cowork to turn survey comments into a brief for leadership?**

With your raw survey export and org roster in the working folder you've pointed Claude at, copy in this recommended prompt:

```
Theme the open-text survey responses, segment by team and tenure where the data allows, and separate loud-minority comments from broad signal. Output a one-page People brief: the top three themes, two or three supporting quotes per theme, and a draft 30-day action plan for each. Never attribute a quote to an individual.
```

It sets the analysis (themes, segments, weighting), the format (one page, three themes, quotes, and an action plan per theme), and the privacy rule. It works with or without the Human Resources plugin.